`contentMode` is an OpenTelemetry setting of the Anthropic PHP SDK client. It sits inside the `traces` array, which itself sits inside the client's `openTelemetry` constructor argument. Setting it to the string `'content'` makes the client record content in the spans for its Claude API calls. This example combines it with a specific tracer provider held in `$tracerProvider`.

```php
use Anthropic\Client;

$client = new Client(
    openTelemetry: ['tracerProvider' => $tracerProvider, 'traces' => ['contentMode' => 'content']],
);
```